Input trimming stacked with prompt caching in Anthropic's triage measurement on Claude Sonnet 5 (August 19, 2026). Consisting of image resizing and tool search, it took 26% off the $0.57 USD cached 20-issue run and 21% off the $1.38 USD cached long run. Relative to the 20-issue job with caching off, at $3.36 USD, the two together saved 88%. Each cost averages three runs, read from the responses' usage fields at Claude Sonnet 5's list prices: cache writes at $2.50 USD and cache reads at $0.20 USD per million tokens. Other models have different cache read prices.